**Running a one-off Claude Code query without saving its transcript**

A scripted Claude Code run that will never be continued has no need for a stored transcript. In print mode (`claude -p`, which prints a response without interactive mode), writing the transcript can be skipped, at the cost of losing the ability to resume that session. This is what `--no-session-persistence` does.

```bash
claude -p --no-session-persistence "query"
```

Two limits apply. The option isn't available outside print mode, and Claude Code continues to save some session files to disk regardless.